`client` and `session_id` are the arguments that let `AgentToolContext(workdir=, client=, session_id=)` fetch an agent's skills in a self-hosted Claude Managed Agents sandbox. With both supplied, each attached skill is downloaded into `{workdir}/skills/<name>/` before any tool call begins, so a skill named `invoices` under a workdir of `/workspace` ends up in `/workspace/skills/invoices/`. The SDK and the `ant` CLI mark the downloaded files executable automatically. Code that implements the download on its own is responsible for setting permissions.